Someone who wants to hunt for hotel deals while staying in a conversation with Claude can use an integration made for that purpose. Its tagline in the Claude marketplace is "Compare hotels and find the lowest rate," and the deals it finds are those on Super.com. The listing carries that same name, Super.com, and its address is claude.com/marketplace/plugins/super-com.